**35 minus 20 is 15, so a Claude cache marker on block 35 should reach my entry at block 15. Right?**

It falls one short. In Claude prompt caching, the lookback (the backward search for an entry that an earlier request wrote) checks at most 20 positions per breakpoint, and the breakpoint block counts as the first of them. With `cache_control` on block 35, position 1 is block 35, position 2 is block 34, and position 20 is block 16.

The window therefore runs from block 35 through block 16. Block 15 would be the 21st position, so the system never checks it from that breakpoint and you get no cache hit, even though the entry at block 15 exists.